**Q: We'd like to reuse a key that's been in our Azure vault for a while. Is it usable for Claude as is?**

Not until it carries the organization tag. A key used as a Claude customer-managed encryption key (CMEK) needs a tag of the form `anthropic-org-<ORGANIZATION_UUID>=true`, and an existing key has to get it first. Verification fails without the tag, and the key must also be one of the supported key types.

`<ORGANIZATION_UUID>` is your Anthropic organization ID, written in lowercase, without the `org_` prefix. You can copy it from the Organization settings page in the Claude Console (https://platform.claude.com/settings/organization), or in claude.ai from the **Organization and access** page under **Organization settings**.